With three features due, a platform engineer at an energy supplier notices he can move only one forward at a time, because he sits watching the agent make each edit. Anthropic's AI-native SDLC playbook says Claude Code's auto-accept mode, where Claude applies each change from an approved plan without a per-edit prompt, alters that job. The shift is away from watching the agent's edits and reviewing its actions, and towards reviewing artifacts after longer autonomous sessions.

According to the playbook, the mode enables parallelism across individuals and the team when used with worktrees. It is also described as fundamental to running the software development lifecycle autonomously and to closing the loop in Stage 6 (Maintenance). The playbook makes it the default only for routine work, and only as guardrails such as hooks and a runnable test suite mature.